The head of customer support at a bike retailer has written a long style guide and wants Claude to follow it in the company's Slack. She wonders how much text will fit.

In the `anthropic_beta_claude_tag_slack_workspace` resource of the Anthropic Terraform provider, `settings.instructions` holds instructions for Claude of up to 8,192 characters. The count is taken after leading and trailing white space is trimmed, so blank lines at the start or end of her text do not use up the allowance. If the guide runs longer, she has to cut it down to 8,192 characters.

```terraform
settings = {
  enabled      = true
  instructions = "Keep replies short."
}
```

Null clears the instructions, and so does blank text: a string of nothing but spaces removes what was stored. A cleared setting is inherited and its old value cannot be restored.